**New here! There are several Claude models and I'm a bit lost. What am I supposed to weigh when picking one?**

Weigh three things across the Claude model family: capability, speed, and cost. The most capable model can be too expensive at scale, and the cheapest one can fall short on quality, so the right pick depends on your workload.

Among the newest models Anthropic measured for cost optimization, the order from lowest to highest cost and capability is Claude Haiku 5.5, Claude Sonnet 5.5, Claude Opus 5.5, and Claude Fable 5.2, the frontier model. Compare candidates on cost per completed task rather than per token. For high-volume work whose outputs you can check, try Claude Haiku 5.5 first. Anthropic's guide "Choosing the right model" covers this evaluation: https://platform.claude.com/docs/en/about-claude/models/choosing-a-model